**How to place capabilities in a Managed Agents agent definition**

An agent in Claude Managed Agents is a stored configuration object, and each kind of capability has its own optional field. These steps show where each one goes.

1. **Start with the required pair.** Supply `name`, a string for humans to read, and `model`, the Claude model ID. No other field is needed for the agent to be valid.

2. **List tools in `tools`.** This array holds three kinds of entries: the agent toolset, the MCP toolset and custom tools.

3. **Declare MCP connections in `mcp_servers`.** Connections to MCP servers have an array of their own. The MCP toolset belongs in `tools`, while the server connection belongs in `mcp_servers`, so keep the two apart.

4. **Reference skills in `skills`.** The array takes skill references and allows at most 500 of them.

5. **Configure `multiagent` if the agent works with others.** Unlike the three fields above, this one is an object and not an array. It covers subagents, dynamic workflows and the advisor.

6. **Keep everything at the top level.** The agent API is flat, so these fields sit directly beside `name` and `model`. Do not nest them in an `agent:{}` sub-object.

The table summarizes the capability fields.

| Field | Type | Contents |
|---|---|---|
| `tools` | array | Agent toolset, MCP toolset, custom tools |
| `mcp_servers` | array | MCP server connections |
| `skills` | array | Up to 500 skill references |
| `multiagent` | object | Subagents, dynamic workflows, advisor |

Any row that the agent does not need can be omitted from the request, since all four fields are optional.